**Q: Batches are the easiest way for us to push lots of test traffic. Any reason not to use one when checking history edits against Claude Sonnet 5.6?**

Yes: a batch can hide the failure you're looking for. The prefix check verifies that the system prompt, tools and earlier messages are unchanged ahead of any thinking block you send back. In a regular Messages API request to Claude Sonnet 5.6, failing it returns a "bound to a different conversation" 400 error by default.

A batch item that fails the same check returns no error by default, and the API can drop its failing thinking blocks. An error-free batch therefore doesn't show that your conversations are append-only. Send the test requests to Claude Sonnet 5.6 outside a batch, where an edit surfaces as the 400 error.